**Q: The support-desk example in single-agent-loop-kit ships a routing accuracy file. I assume the as-tool run used it to compare the multi-agent design with the new one?**

No, it was left alone. `evals/routing_accuracy.jsonl` checks which subagent the router picks first for a request. It has 8 inputs and no runner. The as-tool plan in `anthropics/single-agent-loop-kit`, audited on 2026-10-09, did not use it to compare designs, and the reason it gave was that "a single loop has no route to grade." In this example the router is the agent that becomes the single loop as the subagents fold into it. The plan compared designs on task completion in `evals/golden.jsonl`, an end-to-end eval, instead.